The Wealthbox connector in the Claude marketplace lists tools that create or add records in Wealthbox, a CRM for financial advisors and wealth management firms. Two listed tools begin with "Add": `AddRelatedContact` and `AddTag`. Ten begin with "Create": `CreateComment`, `CreateContact`, `CreateCustomObject`, `CreateEvent`, `CreateNote`, `CreateOpportunity`, `CreateProject`, `CreateTag`, `CreateTask` and `CreateWorkflow`.